Claude 5 and later models, along with Claude Mythos Preview, run with thinking on when a Claude API request has no `thinking` parameter (`Thinking` in the C# and Go SDKs). A response from these models can therefore open with `thinking` blocks. Two adjustments follow. First, find content blocks by checking their `type` instead of relying on position. Second, size the output cap so thinking fits: that cap is `max_tokens`, written `maxTokens` in Java and PHP and `MaxTokens` in C# and Go.